**Q: If Anthropic runs Clio over usage data for research, do personal details end up in the results?**

Clio, Anthropic's system for privacy-preserving usage analysis, is built to leave them out. When Anthropic uses it for research purposes, or to analyze how its products are used in aggregate, Clio anonymizes and aggregates the information automatically. It extracts only general patterns and trends, and it omits private or sensitive details. The output of such a run therefore describes broad tendencies in usage. These properties belong to research and aggregate-usage runs. The different version of Clio that Anthropic uses to improve its safety systems produces results that can be linked back to individual accounts, with viewing limited to a small number of authorized staff.